**Q: When the StockPilot inventory agent writes to a supplier about an order, what does the email say?**

It fills a fixed template from the notify-templates skill, part of the StockPilot workshop in anthropics/cwc-workshops:

```
Subject: PO {{po_id}} — {{qty}} × {{sku}}

Hi {{supplier_name}},

Please confirm PO {{po_id}} for {{qty}} units of {{sku}} ({{product_name}}) at ${{unit_price}}/unit.
Requested delivery: {{requested_date}}. {{expedite_note}}

Thanks,
StockPilot
```

The subject carries the purchase order (PO) ID, the quantity and the SKU, the item's stock code. In the body, the supplier is greeted by name and asked to confirm the order's quantity, SKU, product name and unit price. A requested delivery date and an expedite note follow, and the email is signed "StockPilot".